**Q: My co-founder says setting up Claude API user profiles means telling Anthropic who each of our customers is. True?**

Your co-founder is mistaken. Neither creating user profiles nor using them requires you to share identifying information about your end customers, the customers who use Claude through your product. What Anthropic gains is the ability to tell one customer's API traffic apart from another's and from your own. That works through an opaque ID, which Anthropic assigns when you create the profile and which holds none of the details you provide. You send the ID with each request for that customer, and a restriction or ban can then apply to that profile instead of your whole organization.